**Were Claude 1 and Claude 2 deprecated in the same announcement? I'm cleaning up an internal wiki that lists them together.**

They were separate announcements, so split the wiki entry. Anthropic announced the deprecation of the Claude 1 models on September 4, 2024. The deprecation of Claude 2 came months afterward, on January 21, 2025, in an announcement that also covered Claude 2.1 and Claude Sonnet 3. Your Claude 1 row needs a second date as well, because deprecation and retirement were distinct events: the September 4 notice announced the deprecation, and the Claude 1 and Instant models were then retired on November 6, 2024.